Money going out and money coming in are recorded differently by the Finance Email Tracker listener in the email-agent demo's UI State and Components Specification (anthropics/claude-agent-sdk-demos). Only spending affects per-category figures, while both kinds feed the month's totals, which are keyed by `date.substring(0, 7)` and carry a `net` equal to income minus expenses. Every record points back to its email through `source: email.messageId`. In the TypeScript handler, the branch depends on `classification.type`:

```typescript
if (classification.type === 'expense') {
  state.expenses.push(item);
  if (!state.categories[classification.category]) {
    state.categories[classification.category] = { total: 0, count: 0 };
  }
  state.categories[classification.category].total += classification.amount;
  state.categories[classification.category].count += 1;
} else if (classification.type === 'income') {
  state.income.push(item);
}
```